# Decision guide: escalating a conversation from Claude Haiku or Sonnet

Suppose an application on the Claude API starts conversations on a Haiku or Sonnet model and hands hard ones to another Claude model. Whether the new model can use the earlier thinking blocks (the reasoning Claude returned on previous turns) depends on the pair. An unreadable block causes no error. The API drops it for that request, and the model answers without it.

**Starting on Claude Haiku 5.5?** Nearly any model with preserved thinking works: Fable 5.2, Mythos 5.2, Opus 5.6, Opus 5.5, Sonnet 5.6 and Sonnet 5.5 all read its blocks. Fable 5.1 and Mythos 5.1 are the two that don't. Moving to Haiku 5.5 is more limited, since it can't use thinking from Fable or Mythos models, Opus 5.6, Opus 5.5, Opus 5, Sonnet 5.6 or Sonnet 5.5.

**Starting on Claude Sonnet 5.5?** Choose Fable 5.2, Mythos 5.2, Opus 5.6, Opus 5.5 or Sonnet 5.6, or stay on Sonnet 5.5. Fable 5.1, Mythos 5.1 and Haiku 5.5 lose the reasoning.

**Starting on Claude Sonnet 5.6?** Opus 5.6 is the only other model with preserved thinking that reads its blocks.

**Starting on Claude Sonnet 5 or Claude Haiku 4.5?** Any Claude model reads their blocks, as it does those of Opus 4.8 and earlier Opus, Sonnet and Haiku models. Moving back to that older group is narrower, because its members read only one another's thinking.

Check the thinking setting on that last path. Models with preserved thinking return a 400 error for `thinking: {"type": "enabled"}`. Send `"adaptive"` as the type, or omit `thinking`, which gives adaptive thinking on these models as well. If your requests use `"disabled"` or `"between_tools"`, confirm that the destination model accepts that type.